**Getting an AppRole secret ID into a chart-managed pod**

The AppRole login to HashiCorp Vault expects the secret ID in a file, so a self-hosted Claude Managed Agents server installed with the server Helm chart needs that file inside its pods. Save the value in a Kubernetes Secret in the namespace where the server runs. If the key is called `secret-id`, the chart exposes it at `/run/cma-server/extension-files/secret-id`, and that path is what `approle.secret_id_file` must contain. The chart mounts only the Secret you name for this purpose, and the chart value that names it is `server.extensionFiles.secretName`.